Soren maintains a small Rust crate and a companion npm package. In a Cowork task, Claude installs dependencies and runs `npm audit` without trouble, but the release step fails.

This is by design. When a Cowork task can reach `registry.npmjs.org`, `registry.yarnpkg.com` and `crates.io`, they are download-only: package installs and `npm audit` work, while publishing, unpublishing and account changes are blocked. The block doesn't apply when **Which sites to allow** is **Any website** on an individual plan, or when the organization's **Domain allowlist** is **All domains** on Team and Enterprise plans. It also doesn't apply when an organization deploys Claude Desktop with its own model provider.

Soren has Claude prepare the changes in a folder connected to the task, reviews them, and publishes from a terminal on his own computer. These limits aren't a security boundary, so he shouldn't rely on them alone to keep data inside the virtual machine.